**Constraint removal and description updates in SDK helpers**

Constraint removal and description updates are the first two transformation steps in most Claude SDK helpers for structured outputs. The helper takes out constraints that the feature doesn't support, for example `minimum`, `maximum`, `minLength` and `maxLength`, then writes each one into the description of its field. The field below is sent to Claude as a plain integer whose description has gained `{minimum: 100}`. The Java SDK doesn't transform schemas and rejects such constraints locally.

```json
{ "type": "integer", "minimum": 100 }
```